"Default to streaming" is the recommendation for the Claude API Python SDK, and it means opening requests with `messages.stream()` and collecting the result with `.get_final_message()`. The pair returns the complete response and adds timeout protection. No code for individual events is required, so the request stays about as short as a non-streaming one.

```python
with client.messages.stream(
    model="claude-opus-5-6",
    max_tokens=64000,
    messages=[{"role": "user", "content": "Draft a product description"}]
) as stream:
    response = stream.get_final_message()
```